**Which Plugin changes register as an update**

Editing a Plugin's installation settings or shares does not advance its modification time in the Plugins API. Switching the served version does, and so does pinning an unpinned Plugin to the version it was already serving. New versions normally advance it too, though one saved in claude.ai and held for its content scan counts when it starts being served and may not count at storage. That RFC 3339 value is `updated_at`. Only Claude Enterprise organizations have the API; Claude Console organizations and those with HIPAA readiness enabled do not.